An IT lead at a plastics molder is asked whether Claude could draw on the company's real orders and designs when it drafts documents. His first question is which software it can reach. Claude for Manufacturing, the plugin Anthropic launched on November 12, 2026, works from a manufacturer's own records through four connectors, each a link between Claude and an outside system. They are Autodesk Fusion, Infor, Microsoft 365 and Oracle NetSuite. Each one serves different work. Autodesk Fusion supplies existing models for design variations. Infor lets buyers and planners check purchase orders and stock. Microsoft 365 gives access to procedures, supplier emails and exported reports in shared folders and inboxes. Oracle NetSuite provides orders, inventory, production steps and job costs for quotes. According to Anthropic, that software stays central to how teams run the business.